OpenRush, an SEO and competitor analysis plugin in the Claude marketplace, has a group of tools whose names concern competitors and backlinks (links to a site from other sites). They include `discover_competitors`, `compare_keyword_coverage`, `compare_backlink_gap` and `inspect_backlinks`. Two further tools have AI in their names: `discover_ai_citations` and `inspect_ai_visibility`. All six belong to the plugin's list of 24 tools.